Some AI setups do not wait for a person to direct each move. Given a goal, the AI acts, looks at the result of that action, chooses its next move, and keeps cycling this way until the work is finished. Claude Academy's AI Fluency for Scientists (beta) uses the word "agent" for an AI that pursues a goal by itself in this manner, in contrast with a chat, where the person steers every step.